A maintainer of an MCP server SDK receives a bug report: once a user watches a handful of things, ordinary tool calls stop getting through. The SDK limits how many requests may be in flight, and the watchers have filled every slot.

The MCP Events extension (SEP-3415, created 2026-10-05) has a rule for exactly this. Server SDKs MUST exempt `events/stream` from any general cap on concurrent requests. In push delivery, each subscription is its own long-lived `events/stream` request, and that request does not complete until it is cancelled. A limiter that expects requests to finish and free their slot would keep these slots occupied for as long as the subscriptions last.

The fix is to check the JSON-RPC method before counting: requests with `"method": "events/stream"` bypass the general concurrency cap, while the cap can still govern other requests.